**Q: If my model has a solid DCF, that covers valuation for the initiating-coverage skill's checklist, correct?**

A: No, the DCF (discounted cash flow model) is only one of seven valuation items. The quality checklist for the initiating-coverage skill, in the equity-research plugin of anthropics/financial-services, requires the XLS model to include:

- a complete DCF with all calculations shown
- a WACC (weighted average cost of capital) calculation with all components
- a terminal value calculation
- comparable companies analysis covering 5-10 companies
- precedent transactions analysis covering 5-10 deals
- scenario analysis with Bull, Base and Bear cases
- two sensitivity tables

A workbook without comparables, precedent deals or scenarios leaves those items unchecked.